To tell whether a Claude request on Google Cloud's Vertex AI wrote to the prompt cache or read from it, look at the usage field of the response. A first call with cacheable content performs a write, and the number of tokens written shows up under `cache_creation_input_tokens`. Sending identical content again produces a read, so the value to look for on those later calls is `cache_read_input_tokens`.